**Numbers that join together when they should add up**

Jun's budgeting script compares what a colleague has spent on Claude with that colleague's cap. His totals come out as long runs of digits stuck together, and sorting puts the rows in an odd order.

The values arrive as strings. In the example response of the Claude API's List Spend Limit Increase Requests endpoint, `GET /v1/organizations/spend_limit_increase_requests` in the beta organization part of the API reference, `spend_summary` shows both in quotes:

```json
{ "amount": "50000", "currency": "USD", "period_to_date_spend": "12050.5" }
```

Jun must convert `amount` and `period_to_date_spend` to numbers before doing arithmetic, with a type that keeps the fractional part of `"12050.5"`. The full `spend_summary` object in the example contains `actor`, `amount`, `auto_raise`, `currency`, `period`, `period_to_date_spend`, `scope`, `source` and `spend_limit_id`. Pending requests include it live for the requester.